**Web search in Claude: search times**

Web search in the Claude apps does not always take the same amount of time. Search times may vary based on query complexity, and this appears among the feature's limitations. While a search runs on a supported model such as Sonnet 5.5, Opus 5 or Haiku 5.5, an indicator shows that Claude is searching the web, and Claude processes multiple sources to find relevant content.